**speed="fast" and claude-opus-5-5-fast**

`speed="fast"` and `claude-opus-5-5-fast` are the two identifiers shown in the illustration for Anthropic's changelog entry on fast mode for Claude Opus 5.5 leaving research preview. The first appears in a Python code card, set on Opus 5.5:

```python
speed="fast"
```

The second appears in a JSON body for Microsoft Foundry, where Opus 5.5 fast mode became available for deployments hosted on Azure:

```
claude-opus-5-5-fast
```